**Annotated listing: what each line of the toolset setup does**

Suppose your code has already claimed a work item, held in `work`, from a self-hosted Claude Managed Agents environment (beta, header `managed-agents-2026-04-01`, on the Claude API and Claude Platform on AWS). All that remains is running the tools. The Python SDK helper for this is the session tool runner, `client.beta.sessions.events.tool_runner()`, and it needs a tool list:

```python
from anthropic.lib.tools.agent_toolset import (
    AgentToolContext,
    beta_agent_toolset_20260401,
)

async with AgentToolContext(
    workdir="/workspace", client=client, session_id=work.data.id
) as env:
    tools = beta_agent_toolset_20260401(env)
```

**The import.** Both names come from `anthropic.lib.tools.agent_toolset`.

**`async with AgentToolContext(...) as env`.** This creates the execution context for tool calls. The context defines the working directory and the path policy, and it can download the session's skills. `EnvironmentWorker`, the end-to-end helper, manages this object automatically. With the tool runner, setting it up is your job.

**`workdir="/workspace"`.** Given this working directory, skills are downloaded to `/workspace/skills/<name>/`.

**`session_id=work.data.id`.** The session ID is read from the claimed work item.

**`beta_agent_toolset_20260401(env)`.** The function accepts the context and returns implementations of `bash`, `read`, `write`, `edit`, `glob` and `grep`. Hand that list to the runner as its `tools` option. The runner also accepts `max_concurrent_calls`, the option it shares with `EnvironmentWorker`, which sets how many of a session's tool calls can run at once.

One limit is not visible in the listing. The context's path confinement is a guardrail for the five file tools. It is not a sandbox, and `bash` is not constrained by it.